**Our release tool writes versions like `v2.3.1`. Can I match that string against `manifest_version` to identify a build?**

Not reliably. The Claude Enterprise Plugins API drops one leading `v` or `V`, so `"v2.3.1"` comes back as `"2.3.1"`. The value is also not unique, and it is `null` in these cases:

- What remains doesn't start with a digit, as with `"latest"`.
- It has more than 64 characters.
- It contains anything besides ASCII letters, digits, `.`, `+`, and `-`.
- The `version` was not declared or not recorded.

An upload is never refused because of its `version`, so an odd string gives you no error as a warning. Identify builds by their version IDs, prefixed `pluginver_`.